The head of IP at an electronics maker with several hundred patents wonders whether he can cancel the docketing subscription now that his team tracks renewals with Claude. The portfolio skill in the ip-legal plugin of Anthropic's claude-for-legal repository says plainly that it is not meant for that.

It does not replace an IP management system for multi-hundred-asset portfolios. Systems like Anaqua, CPA Global, Clarivate and Alt Legal have direct registry feeds, deadline automation and annuity payment services. The skill, run as `/ip-legal:portfolio`, computes deadlines from dates it is given and files nothing. It is best suited for smaller portfolios, or as a lightweight layer that surfaces what the system of record shows. For a portfolio of his size, the second use fits: keep the IP management system and connect the skill to it.